**"Meeting with Registration" pattern in the Zoom plugin**

"Meeting with Registration" is one of the patterns in the meeting lifecycle example of the Zoom plugin (`partner-built/zoom-plugin` in Anthropic's knowledge-work-plugins GitHub repository). It creates a scheduled meeting, `type: 2`, through the Zoom REST API and configures registration inside `settings`. According to the example, `approval_type: 0` gives automatic approval and `registration_type: 1` means attendees register once. The sample also sets `meeting_authentication: false`.

```javascript
const meetingWithRegistration = {
  topic: 'Product Demo',
  type: 2,
  start_time: '2025-03-15T14:00:00Z',
  duration: 60,
  settings: {
    approval_type: 0,  // Automatic approval
    registration_type: 1,  // Attendees register once
    meeting_authentication: false
  }
};
```